LTM and NTM are the two time bases on which trading multiples, such as enterprise value to EBITDA or price to earnings, are calculated according to the valuation reference of the initiating-coverage skill in Anthropic's anthropics/financial-services repository. LTM stands for Last Twelve Months and is historical. NTM stands for Next Twelve Months and is forward-looking. The reference, part of the equity-research plugin, has analysts compute both and states that NTM is the preferred basis.